**I found `form-generation` and `plain-language-letters` in the legal-clinic skills folder. Should my students be using those?**

No. Both skills are deprecated in the `legal-clinic` plugin (Claude for Law School Clinics, from Anthropic's claude-for-legal repository), and their folders are kept for reference only. Each one points to a replacement. In place of `form-generation`, students use `/draft`, which produces jurisdiction-aware first drafts. In place of `plain-language-letters`, they use two commands: `/client-letter`, for routine correspondence from templates, and `/status client`, which produces a case summary for a client audience.